**Briefing: Anthropic's Research Desk workshop**

"Workshop: staff a research desk with agents" is kept in the `research-desk/` folder of Anthropic's GitHub repository anthropics/cwc-workshops. It is billed as the financial edition of the Claude Managed Agents workshop for the AI.Engineer World's Fair. The coding workshop gave a single agent a standing job on a repository. This one builds a different shape of long-running system, which it calls a desk. On a desk, many agents work in parallel and pool what they learn into shared memory, and the user coordinates them by talking to one agent. A web console sits in front, and its server does the orchestrating.

**What a participant has at the end**
- A head-of-research agent that takes portfolio questions.
- A pool of filing analysts, which the head dispatches on demand.
- A memory store that builds up the desk's knowledge from run to run.
- A weekly memo that writes itself.

**How it is taught.** Participants write the key parts themselves. Those parts are left as numbered `TODO(workshop-N)` stubs, and each stub's comment spells out the shape of the code to write. An act opens with filling in its stubs and then running the result. Anyone who gets stuck can find finished versions of the stubbed files in `solutions/`. In Claude Code, typing `/workshop` starts a bundled coach that makes or guides each change and explains it.

**What to bring**
- An Anthropic API key with Managed Agents access, created in the Claude Console under Settings → API keys.
- Node.js 22+.
- An email address for the SEC. EDGAR requires a contact identity on automated requests, and any real address works.